**A letter to a colleague taking over our Claude cost search**

You asked how to read the material I left you for our Claude API agent. Here are the habits I would keep, with the benchmark findings that motivate them. Check each one against our own eval.

Start in the transcripts. For every scaffold instruction, meaning the standing procedural text in the prompt, tally what it demands: plan-file writes, forced reasoning blocks, capped or repeated reads, per-edit suite runs, narration phrases. Then deduct the times each marker appears in the prompt itself. Skipping the deduction makes static text look like obedience. This tally is called an engagement census, and it comes before any edit.

While reading, watch for the traces that diligence wording leaves. In measured evals, "verify twice" showed up as duplicate lookups and re-deliberation, and "be maximally thorough" showed up as unneeded tool calls.

You may be tempted to counter a costly habit by adding a new standing directive. Do the subtraction first. Take the saving from the changed behavior and remove the cost of the directive's tokens, which go out with every request and should be priced at the real cache-adjusted rate, the one that reflects cached input.

When two variants tie, write down which metric tied. A measured ablation compared a cleaned opener with and without a forced-reasoning ritual. The held quality gate came out exactly even, while the partial-credit diagnostic shifted, so a report that says only "tied" omits part of the result.